**Q: Two of us edited the settings file for our self-hosted Managed Agents server, and each added a `mail` section. I expected the later one to win. Instead the log says `a key is written twice`.**

A self-hosted Claude Managed Agents server reports the duplicate as a settings error. The message `a key is written twice` means that two sections in the settings file have the same name, which in your case is `mail`.

Merge the two into a single section. Move the settings from both under one `mail` section, keep one value for anything that you both set, such as `mail.host` or `mail.port`, and delete the leftover section. Then restart the server.